An operations engineer runs a Python health check that reports when his organization's telemetry last arrived and what the last failure was. It reads those fields from the beta telemetry destinations resource, and after an upgrade of the Anthropic Python SDK it no longer finds them in the old place.

Version 2.22.0 (2026-12-16) explains the symptom. It added telemetry destinations outside beta and removed deprecated fields from the beta resource, which stopped sending a beta value by default and took on the same fields as the generally available API. Three fields are now read one level deeper than `delivery_health`:

```
delivery_health.traces.last_error
delivery_health.traces.last_error_at
delivery_health.traces.last_success_at
```

If his tooling also deletes destinations, it needs one more edit: the API's response to a delete has `telemetry_destination_id` instead of `id`.